**Which authority must the gateway's certificate trace back to?**

Priya, a network engineer at a logistics firm, is preparing a gateway inside her company's network that will be reached through a tunnel. She needs to know which signing authority the gateway's server certificate has to trace back to, and she wants to look it up from her Terraform code.

The Anthropic Terraform provider (`anthropics/anthropic`) has a data source for this, `anthropic_beta_tunnel_certificate`. It represents a CA (certificate authority) certificate attached to a tunnel. The server certificate of the gateway in her network must chain to that CA certificate, so Priya has to give the gateway a server certificate whose chain leads to it.

```hcl
data "anthropic_beta_tunnel_certificate" "ca" {
  certificate_id = "tcrt_..."
  tunnel_id      = "tnl_..."
}
```

The provider is public beta, pre-release software, and Anthropic notes that breaking changes may require updates to her configuration.